**The parent chain above a Managed Agents turn span**

*With SDK and API tracing both on for Claude Managed Agents, what do I pass through walking up from a turn span?*

For a turn that a request started, the direct parent of `anthropic.session.turn` is the API's `SERVER` span for that request, and above it sits the Anthropic SDK's `CLIENT` span of the same name. Reading top down for a sent message:

1. `anthropic.sessions.events.send`, kind `CLIENT`, emitted by the SDK in your application.
2. `anthropic.sessions.events.send`, kind `SERVER`, emitted by the API.
3. `anthropic.session.turn`, the agent turn that the request starts.

A span is one timed step in an OpenTelemetry trace. Don't assume that the child fits within its parent's time range, because the turn can keep running after the server span has ended.